**When does it make sense to simply accept a DMCA takedown, and what does that cost us?**

The takedown skill in Anthropic's claude-for-legal ip-legal plugin calls this Option A in respond mode: comply and let the takedown stand. It fits two situations, when the sender is right or when the fight isn't worth it. The cost is that your content stays down, and the skill notes that this may affect SEO, accounts on services with strikes policies, and the livelihood of creators. If you choose this route, the next step is to log the event, confirm that there are no counter-notice deadline issues, and move on.